On-call engineers like their incident-investigation agent until about the sixtieth log query. By then the pause before Claude's first word has stretched, and it varies from step to step.

Part of that wait comes from how an ordinary Messages API loop works. Each turn uploads the entire conversation again, and the API validates and tokenizes all of it again, however little changed.

Message threads, a beta on Claude Platform enabled with the `message-threads-2026-08-12` header, target this cost. The server holds the conversation briefly, and the agent sends only what is new plus the previous response `id`. Most of the upload, validation and tokenization then covers just the latest turn. Requests shrink, and time to first token, the delay before output starts, stays lower and steadier while the conversation grows. Long agent loops such as this one benefit the most.